"Claude on Google Cloud", a Claude Academy course, teaches prompting as both design and evaluation. Learners design and evaluate prompts using systematic testing workflows and automated grading techniques. They also apply prompt engineering principles, including XML tag structuring, example-based learning and output control. Two of the course's sections are named for these subjects: Prompt evaluation and Prompt engineering techniques.